**Q: Wasn't the February 2025 update to Anthropic's Privacy Policy the big one about using chats for model training?**

No, that came later in the year. The update effective February 19, 2025 consisted of minor changes that clarified how users can use Anthropic's services. The clarifications included optional features, such as integrating with other applications and sharing content with others. The change you are remembering, which said Anthropic may use consumer users' chats and coding sessions to improve Claude if they choose to allow it, was announced for September 28, 2025 and had its effective date moved to October 8, 2025.